To have Claude answer the way a person in a certain role would, such as a patient math tutor, a developer using the Claude API names that role in text sent with the request. Claude tries to match how someone in the role would respond. The same text guides Claude's responses more generally and helps it stay on task. This text is the system prompt.